A bare symbol is ambiguous across four dollar currencies, and it renders wrong in a mono column. For those two reasons Anthropic's Small Business plugin bans a lone `$`, `£` or `€` from anything its skills emit and puts an ISO code in front instead, such as `GBP 1,240`. Short forms retain the code (`AUD 1.2m`, `GBP 43k`). In a spreadsheet the number format is `"GBP "#,##0.00` where `$#,##0.00` would otherwise be used, with negatives still shown in red. The requirement belongs to the plugin's currency and locale rule in `small-business/shared/currency-and-locale.md`.